**Most people who'd use my Rust MCP server have never installed Rust. How should I publish it to the MCP Registry?**

Publish it as an MCPB package, with `registryType: mcpb` in `server.json`. An MCPB package delivers a prebuilt binary hosted on GitHub or GitLab Releases, so end users need no toolchain at all. When your priority is "no Rust toolchain required," it is the right choice.

The alternative, Cargo (`registryType: cargo`), distributes source through crates.io and expects users to have `rustup` so that they can run `cargo install`. The MCP Registry supports both paths for Rust authors. It is in preview, which means breaking changes or data resets are possible before general availability.